**Artifacts and files Claude made for me in claude.ai: do they survive the import into Claude Desktop on 3P?**

Only partly. When you import from Claude Enterprise into Claude Desktop on 3P (Claude Desktop on a third-party provider), the final version of an artifact Claude created in a conversation arrives as an output file. Earlier versions don't come over, and a size limit applies, so export or download the artifacts you need.

The final version of a file written with Claude's file-creation tool also arrives as an output file. Word, Excel, PowerPoint, and PDF files are the exception: they aren't in exports, so download them from the conversation.